Mei runs a small online shop and asks Claude to write product blurbs that are "short and friendly". Some drafts come back chatty, others stiff. She keeps adding adjectives to her instructions without getting closer.

Putting examples in the prompt addresses this. A reference answer in the Claude Cookbook's retrieval augmented generation (RAG) guide (July 2, 2024) gave the key benefit: examples reduce misinterpretation of instructions and lead to more accurate outputs from Claude. An answer by Claude 3 Haiku that also mentioned better consistency and handling of complex tasks was judged correct.

Mei can paste in a few blurbs she already likes. The same guide mentions multishot prompting, meaning prompting with several examples, using `<examples>` tags:

```xml
<examples>
A soft wool scarf for cold mornings. Machine washable.
A sturdy mug that keeps tea company all afternoon.
</examples>
```